An identifier such as `rbac_group_012rppKaSVsmTo6NqRDXQXNF`, starting with `rbac_group_`, is the form in which the Claude API's example shows the ID of an RBAC (role-based access control) Group. The same example object also holds the value `"rbac_group"`, with no trailing underscore. The first value is the `id` field and the second is the `type` field of the example response from Get RBAC Group, a beta organization endpoint that is available only to Claude Enterprise organizations.